**Retried a slow turn, got 400 `thread_continue_in_flight`. Meaning?**

Another continue request built on the same response `id` hasn't finished yet. Usually it's your own first attempt, the one you were retrying.

The error belongs to message threads, the Messages API beta (header `message-threads-2026-08-12`) in which a continue request sends only new messages plus the previous response's `id`. You have two ways forward. Wait for the running request to complete, then continue from the response `id` it produces. Or replay: send the entire conversation, with `system` and `tools`, in a new create request using `"thread": {"type": "create"}`.

The rejected retry never reached the model, so it used no tokens and didn't alter the thread or its expiry.